Detecting the moment a Zoom cloud recording begins relies on one of the recording events available via Zoom WebSockets. The sample in the Zoom plugin's event reference lists `recording_start` in `payload.object` separately from `start_time`, alongside `id`, `uuid`, `host_id` and `topic`. This event is named `recording.started`, and the object in its sample is:

```json
"object": {
  "id": 1234567890,
  "uuid": "abcdefgh-1234-5678-abcd-1234567890ab",
  "host_id": "xyz789",
  "topic": "Weekly Team Sync",
  "start_time": "2024-01-25T10:00:00Z",
  "recording_start": "2024-01-25T10:01:00Z"
}
```